**How to connect a Swift app to App Attest**

App Attest lets real installations of an iOS or macOS app reach the Claude API at `api.anthropic.com` with no API key in the build. On the app side, the setup lives in Claude for Foundation Models, the Swift package that Anthropic provides for Apple Foundation Models. The package is a beta that needs the OS 27 betas, and its APIs might change before the beta ends.

Before starting, have your Apple Developer Team ID ready and confirm that you hold the admin role in your Claude Console organization.

1. Open the app target in Xcode and add the **App Attest** capability under **Signing & Capabilities**.
2. Visit `platform.claude.com/keys/app-integrations` in the Claude Console and click **Create app integration**. An app integration is the registration record for your app.
3. Give it a name and pick the workspace to bill. That choice is fixed afterward, and the workspace must not have Anthropic Human Review turned off.
4. Supply the Team ID and up to 32 bundle IDs, then create the integration.
5. Copy the client ID, which begins with `clid_`, from the **Overview** tab.
6. Pass that client ID to the package's `.appAttest(clientID:)` setting in your Swift code.

You write no attestation code. On first use on a device, the package requests a challenge from Anthropic, attests the device with Apple's `DCAppAttestService`, and trades the verified attestation for an access token. It also obtains new tokens as old ones expire after 1 hour. Test this flow on a physical device with a Secure Enclave.